**So I opened the setup link from the email for our new Claude Platform on AWS organization, and the browser says "Signed in as a different account". Did I ruin the link by opening it in the wrong browser session?**

You can carry on from that page. Click **Log out and continue**, and the page reauthenticates you with the email address that was entered during setup, which is the organization owner's address typed in at `platform.claude.com/partner-signup`. After that, fill in the organization details form (organization name, entity type, country, intended use) and click **Complete setup** to create your Anthropic organization.